The per-vault credential limit in Claude Managed Agents (beta) is 20. A vault groups the credentials associated with an end user so that a session can reference them by ID. Credentials come in two categories: MCP credentials (`mcp_oauth`, `static_bearer`, `wag`), keyed by `mcp_server_url`, and environment variable credentials (`environment_variable`), keyed by `secret_name`. The maximum of 20 is stated for the vault, not for the workspace or the agent.